Out of all the results a search returns, often only two or three deserve a full read. Claude can judge relevance from the search snippets and then pull complete pages for that short list alone, which avoids fetching every result in advance. A Claude API request enables this with two entries:

```json
{
  "tools": [
    { "type": "web_search_20260209", "name": "web_search" },
    { "type": "web_fetch_20260209", "name": "web_fetch" }
  ]
}
```

Web search provides the candidates and web fetch provides the content. The combination is called cite-then-fetch.